**My derived rate for priority traffic on the Claude API comes out as zero. Are those tokens free, or is my math off?**

The zero comes from the report itself. In the Usage and Cost Analytics API, rows whose `service_tier` is `priority` show a token cost of zero, so they can't give you a usable rate. When you derive effective rates by dividing amounts from `GET /v1/organizations/analytics/cost` by token counts from `GET /v1/organizations/analytics/usage`, drop the `priority` rows. Group both reads by `model` and `service_tier` so that those rows are separate and can be removed. If priority tokens stay in the denominator while adding no cost to the numerator, the rate you compute comes out too low.